Model entitlements, spend limits, and pooled group budgets are three of the usage controls available to Claude Enterprise admins in the unified Claude experience, which combines chat and Cowork. Model entitlements set which models each role can use. Spend limits apply at the organization, group, and member level. Pooled group budgets give a group one shared monthly amount to draw from.